The first question when choosing how to recover from Claude refusals is whether the API can retry for the model and platform in use. If it can, a single request is enough, and server-side fallback is the right pick. If it can't, and the calls go through a Claude SDK, the SDK can resend the refused request to a listed model, at the price of a second request. That two-request route is the beta feature named client-side fallback.